Imagine that a test from your live listing fails and you want people to stop seeing **Continue with Claude** when they add your connector while you fix the cause. Expect a delay of about 2 hours, the same as for turning the dialog box on. For sign-up from your connector (signing in with Claude beta), the way to have it disabled is to contact Anthropic support.